Claude Managed Agents sessions that run at the same time can read prompt cache entries written by one another. Anthropic observed this in its October 7, 2026 run on Claude Haiku 5.5, where the five attempts at each task ran side by side. The caching factor, meaning uncached token cost divided by cached token cost, reflects the sharing. It is 1.7 when every session is priced by itself and 1.9 on the token counts as they were actually recorded.